**We use the tool search tool. Can I pre-declare tools that aren't available yet as deferred and assume Claude won't touch them?**

No. When the tool search tool is part of a Claude API request, search can find a deferred tool and call it, so `defer_loading: true` does not hide a tool that isn't ready.

Leave such a tool out of `tools` altogether. On the turn it becomes available, append it with `defer_loading: true` and announce it through a `tool_addition` block in an appended `role: "system"` message (beta `mid-conversation-tool-changes-2026-07-01`). This late append is safe on models with preserved thinking, such as Claude Fable 5.2, where earlier reasoning is checked against the conversation prefix, because an unreferenced deferred tool lies outside that prefix.